**What the Confirm button does when a key is attached**

On Claude Platform on AWS, customer-managed encryption keys (CMEK) involve two separate actions in the Claude Console. Adding registers an AWS KMS key by its ARN. Attaching binds an added key to a workspace, and this second action has lasting effects.

The procedure is short. At the top of the Data retention page, an admin selects the workspace in the dropdown menu, chooses the key under **Encryption key**, and clicks **Save**. A checkbox asks for confirmation that the admin has read the CMEK documentation, and **Confirm** completes the change. The message **Workspace settings updated.** signals success.

Attaching includes a test of the key, made of one encrypt call and one decrypt call. For this reason a flaw in the key policy surfaces at this moment, and it can appear as a KMS access error.

Two results are permanent. The first is the binding itself: the key cannot be taken off the workspace, and no other key can be swapped in for it. The data it protects depends on the key's continued existence, so if someone deletes the key in AWS KMS, Anthropic has no way to recover that data. The second concerns Access Transparency, a separate feature that Anthropic approves per organization. Attaching a key switches it on for the workspace if it was not on already, and it cannot be switched off.

Evidence of use appears on the AWS side. After the attached key takes effect for the workspace, AWS CloudTrail records the calls made to it.